**Getting a 400 when I change a service account's role. The workspace was archived last month. Related?**

Very likely. The Update Service Account Workspace Member endpoint in the Claude API's beta organization API, `POST /v1/organizations/workspaces/{workspace_id}/service_accounts/{service_account_id}`, responds with HTTP 400 when `workspace_id` points to an archived workspace. A valid `workspace_role` such as `"workspace_user"` does not change that outcome, because the archived state of the workspace is what causes the error. If your script loops over many workspaces to adjust roles, skip the archived ones. Archiving matters on the other side of the path too: a service account that is itself archived cannot be updated, and the request is rejected.